Starting the agent server by hand for a brewery's keg-inventory assistant, a developer redirects its standard output into a file to keep a history of errors. Log lines keep scrolling across the terminal, and none of them land in the file.

The self-hosted Claude Managed Agents server writes its log to standard error, so that is the stream he has to capture. Searching the disk for a log directory won't help either: the server keeps no log files of its own.

For a lasting deployment, running the server under Docker, Kubernetes, or a service manager removes the manual redirect, because that system collects the log from standard error. How long the lines survive is then decided by his log pipeline. If he wants several months of error history, the pipeline is the place to set that retention.